A developer generates long security-awareness training scripts in a nightly job that makes non-streaming calls. Reviewing costs, he finds charges for output tokens whose text never appeared in any response he saved, and he suspects a billing bug.

His job uses server-side fallback, the beta Claude API feature (header `server-side-fallback-2026-07-01`) that retries a refused request on another model and returns one response. Under its billing rules, the attempt that answered the request is billed. An attempt that declined partway through its output is billed as well, and that charge includes output that a non-streaming response leaves out.

So when the first model writes several paragraphs and then declines, he pays for those paragraphs even though his saved response doesn't hold them. To account for them, he reads `usage.iterations` in the response, which records every attempt with its `model` and `output_tokens`.